**Worked example: one question through Kepler Finance**

Suppose an analyst asks Kepler Finance, Kepler's research platform for financial services, for a company's inventory days outstanding over the last eight quarters. The steps follow the design that Anthropic described on April 30, 2026.

1. **Work out what the answer needs.** The model has to identify the right formula, the correct fiscal periods and any restatements that might affect the numbers. Kepler's multi-stage pipeline gave this kind of complex reasoning to Opus 4.7: decomposing intent, resolving ambiguity and producing a structured execution plan. Sonnet 4.6 took the higher-throughput stages, where tasks are more constrained.

2. **Deal with ambiguous terms.** Financial terminology is overloaded. In Kepler's benchmarking, when a term had two possible meanings, most models chose one and carried on, while Claude (version not specified in the report) paused for the analyst's decision. CEO Vinoo Ganesh ranks that behavior above any benchmark score, since a wrong assumption made early breaks everything downstream.

3. **Interpret against the corpus.** Claude reads the question against everything indexed and reconciles differences in terminology across companies and time periods. Anthropic put that index at 26M+ SEC filings, 50M+ public documents, 1M+ private documents and 14,000+ companies in 27 global markets, reached in under three months. It includes earnings call transcripts, IR presentations, consensus estimates and private data.

4. **Retrieve and compute.** Kepler's retrieval layer pulls the figures from verified SEC filings and computes the result.

5. **Deliver and trace.** The results are assembled into the desk's Excel template. With a single click the analyst can follow any number back to its exact line item, highlighted in the source document.